# How to Build an Inventory of Claude Agents and MCP Servers

An organization that wants a list of the agents, tools, and MCP (Model Context Protocol) servers in use with Claude can get one from a platform integrated with the Claude Compliance API. These steps apply to Claude Enterprise.

1. **Enable the API.** Ask the Primary Owner to turn on the Compliance API under Organization settings > API. No other role can do this.

2. **Create an access key.** On the same page, click "+Create key" under Keys. The Primary Owner can create a key that covers every linked organization, while an Owner's key is limited to that Owner's organization.

3. **Pick a platform by what you want listed.**
   - *Agents, MCP servers, skills, and plugins:* Sun Security discovers and inventories them across Claude, Claude Code, and Cowork. It adds endpoint, SaaS, cloud, and identity context to surface sensitive-data exposure and risky agent behavior.
   - *Unsanctioned MCP connections:* Surf AI reads Claude usage, detects these connections, ties each to an accountable owner, and drives remediation.
   - *Users, agents, MCP servers, connectors, and tools:* Valence Security shows these for both Claude Enterprise and Claude Platform. It correlates the activity with identities and configurations elsewhere in the environment, which helps teams detect risky behavior and remediate exposure.
   - *An AI inventory for reporting:* Vanta builds one in its AI Governance product from Claude Enterprise chats and from Claude Code and Cowork sessions, supporting usage monitoring and audit-ready reports.

4. **Check availability.** Vanta's integration is in beta, open to select Vanta AI Governance customers who use Claude Enterprise, and general availability is planned for January 2027.

5. **Connect the platform** by following the vendor's setup documentation.